**Moving a Claude Enterprise MCP tunnel from Helm to Docker Compose: certificate upkeep**

*On Kubernetes I never touched the proxy's certificate. We're rebuilding on a Linux host with Compose. Anything new on my plate?*

Yes, scheduling renewal of the server certificate becomes your task. That certificate is how your proxy identifies itself to Anthropic. When the setup component of the tunnel stack creates it, it is valid for 90 days. The Helm chart schedules the renewal, which explains why you never had to think about it. Under Docker Compose, you set up that schedule yourself. If the server certificate expires, requests through the MCP tunnel fail. The 90-day figure applies to certificates that the setup component creates, and upkeep differs if you supply your own.